# Troubleshooting: connectors and Setup after Claude Desktop v20.10192.0 (3P)

The entries below apply to third-party (3P) deployments and trace symptoms to changes from v20.10192.0 (2026-12-29). `managedMcpServers` is the setting that lists an organization's managed MCP connectors.

**A remote connector isn't loaded after automatic sign-in was configured.**
The release added `oauth.autoConnect` (sign-in through the user's Windows sign-in) and `oauth.enterpriseManaged` (sign-in through an identity provider such as Okta), both of which removed the Connect press. An entry missing a setting that they required caused the connector not to load. Add what is missing.

**No workspace folder or plugin MCP server is allowed.**
Check whether someone removed the last entry of `allowedWorkspaceFolders` or `allowedPluginMcpServers` in Setup or the admin console. From that release on, doing so made the list allow none. Pick Not set to allow all.

**Users aren't asked about bootstrap-delivered settings.**
"Trust bootstrap-delivered settings" in Setup turned into a menu of Not set, Trust, or Ask each user. Select Ask each user, then export the profile again.

**A tool runs without a prompt in a new Code session over SSH.**
For tools of `managedMcpServers`, an "Always allow" answer could now carry over to later sessions on the same host. Set `mcpPersistentAlwaysAllowEnabled` to `false` to prevent that.

**Claude saves files to Google Drive but not to OneDrive.**
Where `mcpFileUploadsEnabled` was `true`, Claude gained the ability to attach files to Gmail messages and save files to Google Drive. Saving to OneDrive and SharePoint depended on the organization hosting the Microsoft 365 connector itself.